Support walkthrough spaces are a Unity scenario for the Zoom Video SDK, listed third of five in the video-sdk skill of the partner-built Zoom plugin for Claude in Anthropic's knowledge-work-plugins repository. They give an agent and a customer co-presence, meaning that both are present together in a guided Unity environment. The state of the Unity scene is tied to the roles of the participants in the session.